# Troubleshooting: Claude Code ignores the team's `.mcp.json` entry

**Symptom.** A teammate changed an MCP (Model Context Protocol) server in the repository's `.mcp.json`, the file that holds project-scoped servers, but your Claude Code sessions keep using other values.

**Likely cause.** You have a server of the same name at local scope, which ranks above project scope. Claude Code connects once and uses the higher-ranked entry.

**Check the project entry.** A command with `--scope project` makes Claude Code create or update `.mcp.json` automatically:

```bash
claude mcp add --transport http shared-server --scope project https://example.com/mcp
```

```json
{
  "mcpServers": {
    "shared-server": {
      "type": "http",
      "url": "https://example.com/mcp"
    }
  }
}
```

**Check for a local entry.** Commands with `--scope local`, or with no scope flag, write to `~/.claude.json` instead. These two are equivalent:

```bash
claude mcp add --transport http stripe https://mcp.stripe.com
claude mcp add --transport http stripe --scope local https://mcp.stripe.com
```

Run from `/path/to/your/project`, either one produces:

```json
{
  "projects": {
    "/path/to/your/project": {
      "mcpServers": {
        "stripe": {
          "type": "http",
          "url": "https://mcp.stripe.com"
        }
      }
    }
  }
}
```

Open `~/.claude.json`, find your project's path under `projects`, and compare the names under `mcpServers` with those in `.mcp.json`. A match, such as `shared-server` in both files, explains the symptom.

**Why partial changes don't come through.** Claude Code uses the whole entry from the highest-precedence definition. Fields are not merged across scopes, so a header added only in `.mcp.json` is unused while the local entry wins. Delete the local entry if you want the team's definition to apply.